A nonprofit's policy analyst has results from a conversation with several hundred commuters. Her board wants numbers, wants to know which answers move together, and wants to read responses about bus fares. She asks what she can call on from Claude.

The study ran on Remesh, which combines open-ended responses with polls, rankings, and audience segmentation. The Remesh connector for Claude lists six analysis tools:

- `get_analysis_result`
- `get_correlation_matrix`
- `get_crosstab_participant_stats`
- `get_quantitative_stats`
- `get_relevant_insights`
- `get_relevant_responses_and_poll_results`

Judging by their names, `get_quantitative_stats` fits the request for numbers, `get_correlation_matrix` fits the question of which answers move together, and `get_relevant_responses_and_poll_results` fits the fare responses. The connector lets her explore results across topics, sentiment, poll statistics, and segments, then pull findings into a board report grounded in what the commuters actually said.